Claude Tag, which brings Claude into Slack channels on Team and Enterprise plans, accepts several kinds of work from the people in a channel. It can reproduce a bug and open a pull request, turn a decision thread into a doc, or assemble the state of a project. It can also investigate a slowdown, for example by pulling p99 latency from Datadog and diffing a deploy against main. Which services it reaches depends on what has been connected for it.